A custom role on the Claude Enterprise plan is a set of permissions that grant or restrict access to specific capabilities. Examples of those capabilities are chat, Claude Cowork, unified Claude, Claude Code, and web search. The permissions also cover the connectors that the organization has added, such as Slack or Google Drive. The role affects only members whose role is set to "Custom."